# Migration note: moving an EFS gateway on Amazon Bedrock from `Converse` to the Anthropic Python SDK

Enterprise Frontier Safeguards (EFS) keeps retained prompts and responses in customer-controlled storage. A platform, meaning a company that serves Claude to its own end customers through Amazon Bedrock, gives each EFS end customer a Bedrock project linked to a user profile that identifies that customer to Anthropic. This note covers a gateway switching from `Converse` to the Anthropic SDK for the models that EFS covers.

**What stays.** Requests still go to the `bedrock-runtime` endpoint in the project's Region, and they still carry both IDs. Application inference profiles remain unusable on any request that names an end customer's project.

**What moves.** Install the latest SDK version and its Bedrock package. Its `bedrock-runtime` client calls `InvokeModel`, so both IDs change position, for streaming calls too:

| ID | Before (`Converse`) | After (`InvokeModel`) |
| --- | --- | --- |
| Project | `projectIdentifier` in the body | `X-Amzn-Bedrock-ProjectIdentifier` header |
| `user_profile_id` | `additionalModelRequestFields` | Body |

```python
from anthropic import AnthropicBedrock

client = AnthropicBedrock(aws_region="us-east-1")

message = client.messages.create(
    model="us.anthropic.claude-fable-5-2",
    max_tokens=128,
    messages=[{"role": "user", "content": "Hello"}],
    user_profile_id="uprof_011CZkZCu8hGbp5mYRQgUmz9",
    extra_headers={"X-Amzn-Bedrock-ProjectIdentifier": "proj_abc123def456"},
)
```

The Messages API differs again: it reads the project from the `anthropic-workspace-id` header and `user_profile_id` from the body. AWS SDKs accept the project ID as `projectIdentifier`.

**Migration risk.** The SDK's workspace ID argument does not name the project, so don't put the project ID there. The two IDs also fail differently. Dropping the profile, or sending one that isn't linked to the project, produces a 400 error. Dropping the project can produce a normal response, served without EFS and with no error, so a successful test call doesn't prove that the header was sent.